"established: open" is a verdict that the plan brief of `/math-proof:siege`, a skill in Anthropic's math-proof plugin, treats as not final. The same holds for a verdict that the goal is beyond the state of the art. Later rounds must not inherit either one as settled. The judge, the sub-agent that plans each round, is told to reopen the question and aim attempt queries directly at it, meaning queries that try to prove it, refute it or reduce it to something strictly easier.